# Glossary for preserved thinking on Claude Platform

Preserved thinking determines which resent thinking blocks (Claude's reasoning from earlier turns) a model can use. It applies to Claude Fable 5.2 and 5.1, Mythos 5.2 and 5.1, Opus 5.6 and 5.5, Sonnet 5.6 and 5.5, and Haiku 5.5.

**Account.** The unit to which some models' blocks are tied. It means the AWS account on Amazon Bedrock and the Google Cloud project on Claude Models on Google Cloud (Google managed). It means the organization on the Claude API, Microsoft Foundry, Claude Platform on AWS, and Claude Models on Google Cloud (Anthropic managed).

**Fallback after a refusal.** A switch in which a permitted fallback model answers. None of these models can read the refusing model's thinking. Once the requested model resumes, it reads the thinking of both.

**Model switch.** A change of model ID within one conversation. Which model reads whose blocks is identical on all platforms. With several models in a history, each is checked individually against the destination.

**Other provider's turn.** A turn from a non-Claude model, placed last as `text` and `tool_use` content. It leaves Claude's earlier thinking valid.

**Removing sensitive or injected content.** Deleting secrets, personal data, or injected text from a history. Every thinking block that follows the first place the content appears is deleted with it, and Claude then works without that reasoning.

**Untrusted file.** A file that the user wouldn't expect Claude to trust. It is sent only inside a `tool_result` block.